Greenhouse vents, pumps and sensors at a plant nursery are run from one small computer, and a hobbyist developer lets Claude operate it through shell commands. When Claude launches several commands at the same moment, the little machine stalls. She wants one command, a breath, and then the next.

What she sees is parallel tool calling. Claude's latest models run independent tool calls simultaneously, including bash commands, which can bottleneck system performance. The behavior responds to prompting in both directions, and this line reduces it:

```text
Execute operations sequentially with brief pauses between each step to ensure stability.
```

With that sentence in her prompt, she steers Claude toward running the sensor check, the vent command and the pump command in order rather than all at once.